A developer who wants security checks to run inside an AI application, ahead of the action being checked, can find a plugin described in those terms in the Claude marketplace. The description there speaks of "real-time security building blocks you call inside your app, before an action happens," delivered by a runtime security platform that ships in the AI code itself. The platform and its plugin are both named Arcjet.